# How to rerun MCP tunnel setup on Helm with a new setup token

Use this repair when an MCP tunnel in Claude Enterprise has a setup token that is missing or that setup failed with. Setup needs that token for work such as adding its certificate authority (CA) to the tunnel. Commands assume `values.yaml` and the install name `mcp-tunnel`; substitute your own install name if it differs. Research preview tunnels need release 3.0.0 or later.

**1. Get a token.** Ask an Owner (Owner or Primary Owner) to create one under **Setup tokens** on this tunnel's page in claude.ai.

**2. Store it.** If the old Secret holds the wrong credential, write down which one first. Then paste the token at the prompt:

```bash
kubectl -n mcp-tunnel delete secret tunnel-setup --ignore-not-found
(
  printf 'Setup token: '; read -rs TOKEN; echo
  [ -n "$TOKEN" ] && printf %s "$TOKEN" |
    kubectl -n mcp-tunnel create secret generic tunnel-setup \
      --from-file=setup-token=/dev/stdin
)
```

Expect `secret/tunnel-setup created`.

**3. Run setup.**

* If `helm history mcp-tunnel -n mcp-tunnel` lists only a failed revision 1, run `helm uninstall mcp-tunnel -n mcp-tunnel`, which keeps the `mcp-tunnel` Secret, and install the chart again.
* After a failed upgrade, keep the release and repeat the same `helm upgrade`.
* Otherwise, keep the release and apply the change. With your own CA, put `--set setup.force=true` after `-f values.yaml`.

Contact your Anthropic account team if the new token fails the same way.

**4. Revoke.** Once setup passes, finish whatever install or procedure it interrupted. Have an Owner revoke each setup token obtained for this install, unless it's already revoked, and delete any `tunnel-setup` Secret. Check the tunnel's CAs now, or wait until the new certificate is served if setup added a CA or your procedure goes on to serve a new certificate.